Priya leads a small mobile team at a tutoring startup. She has to divide the work of getting students into live video lessons between a server developer and an app developer, and she wants to know the order in which things happen.

The Video SDK React Native skill in the Zoom plugin, a partner-built Claude plugin in the anthropics/knowledge-work-plugins GitHub repository, lays out a session join pattern in four steps:

1. The backend signs a Video SDK JWT, the token used to join.
2. The app builds the join config.
3. The app calls `joinSession`.
4. Event callbacks drive the UI state.

This sequence gives Priya her split. The server developer owns the first step. The app developer assembles the config, makes the call, and then updates the screens from event callbacks.